Claude Code shows how an agent can be built from abstract tools, meaning generic and flexible tools rather than highly specialized ones. Its tools include:

- `bash`: run any command
- `read`: read any file
- `write`: create any file
- `edit`: modify files
- `glob`: find files
- `grep`: search file contents

Each one is general, and Claude decides how to put them together for a given programming task.